An operations engineer compares notes and finds that his scheduled Claude Code job on Opus 5.6 runs far past 400K tokens, while his terminal sessions compact near that mark. The auto-compact window, the fill level at which Claude Code compacts a conversation, has a different default in some cases. On a current native 1M model, such as Opus 4.7 and later, it is 1M instead of 400K in Desktop scheduled tasks, cloud scheduled tasks, and sessions in a self-hosted environment. It is also 1M on Claude Code versions before v2.1.334. For a local Desktop session, he should check the Code tab's Claude Code version, which can differ from his terminal's. To compact sooner, he updates Claude Code if it is an older version, or sets a smaller window.